Guessing at access grants has cost a museum's audio-guide team two days. Their script generator uses the Python client `AnthropicGoogleCloud`, and each new colleague gets a copy of whatever access the last one had. The client name contains `GoogleCloud`, which marks the offering as Claude Models on Google Cloud (Anthropic managed), where Anthropic operates the Claude API for a Google Cloud project.

The place to look up which IAM permissions and roles apply to that offering is this reference:

https://platform.claude.com/docs/en/api/claude-models-on-google-cloud-anthropic-managed-iam-permissions

IAM roles are how Google Cloud grants access, and three of them do so for this offering: `roles/claude.admin`, `roles/claude.user` and `roles/claude.viewer`. The team consults the reference before choosing a role for each person.

One caution applies. Claude Models on Google Cloud (Google managed) uses Agent Platform IAM roles, and access to each offering is granted separately, through its own roles.